A founder of a small logistics software firm is deciding where her first two salespeople should get their contact data. Before trying anything, she wants to know how much data a provider claims to hold.

For Lusha, the figures appear in its Claude marketplace listing. Lusha describes itself there as a business contacts database and sales intelligence platform with 515M+ verified contacts, 29M+ companies and 26 dated buying signal types. A buying signal is an event at a company or in a person's career, such as a funding round, a hiring surge or a leadership move, and Lusha attaches a date to each one.

These three numbers are Lusha's own description of its coverage. The founder can reach that database through the Lusha plugin for Claude, which works with every Lusha plan, including Free.